Default Attack Surface Reduction, stage 1 of the attack-surface-analysis skill in Anthropic's Claude Security plugin, lists four further patterns to check for candidates. Redundant authentication channels are alternate login or credential mechanisms that default functionality never exercises. Enumeration paths matter especially where several routes lead to the same identity or metadata. Administrative and diagnostic conveniences reachable by default include debug endpoints and in-application file editors. Fingerprinting emitters are version strings and metadata the application volunteers.